**Can I split `control` on underscores to group things?**

*I see values like `oauth_conditional_access` and `directory_sync_enabled` in Security posture activities from the Compliance API. I'd love to take the prefix as a category. Also, which fields are specific to this event?*

Don't parse it. `control` is the identifier of the security control that the attestation applies to, and it should be treated as an opaque string: store it and compare it whole.

The `org_security_control_attestation_updated` activity in the Activity Feed adds five fields to the standard Activity object, all of them strings: `control`, `action`, `status`, `previous_status` and `review_date`. Some can be absent. For example, a cleared attestation has no `status` or `review_date`, so treat a missing key and `null` alike.